Losing requests to a third party and losing control of certificate authorities (CAs) are the two dangers behind the Claude Enterprise MCP tunnel leak response. Each traces to its own credential. Requests bound for your MCP servers could go to whoever has a copy of the connect token. The ability to add or revoke a CA on the tunnel comes with the setup token and lasts until that token is revoked.